**Q: Beyond the EU arrangement, which transfer mechanisms to the US does the privacy-legal plugin's Privacy Currency Watch give dates for?**

Two more appear under cross-border transfers. According to the Privacy Currency Watch in the privacy-legal plugin of Anthropic's claude-for-legal repository, last verified on 2026-05-10, the UK-US Data Bridge has been in force since October 2023 and the Swiss-US DPF (Data Privacy Framework) since September 2024. They sit alongside the EU-US DPF, which the file dates to July 2023. The file adds a general instruction: for any cross-border transfer that relies on an adequacy decision, the EU Commission's current adequacy list should be checked.